Google Cloud Marketplace, at console.cloud.google.com/marketplace, is where customers manage their subscription and billing for Claude Models on Google Cloud (Anthropic managed), the Claude API run by Anthropic and reached through a Google Cloud project. Setup begins there as well: you find the **Claude Models on Google Cloud (Anthropic managed)** listing, click **Subscribe**, and complete the purchase flow. Subscribing requires permission to purchase in Marketplace on your billing account.